`default` and `slack_default` are source levels under `items.sources.model` and `items.sources.reply_mode` in the `anthropic_beta_claude_tag_slack_workspaces` data source of the Anthropic Terraform provider. A source level is the settings level from which a workspace's value comes. The nested schemas of these two levels list no attributes. The other four levels, `slack_channel`, `slack_grid_channel`, `slack_parent_channel` and `slack_workspace`, differ in that each carries identifiers.